# Three "ignore" mechanisms in Claude Code, compared

Claude Code changed three separate ignore-related behaviors between October 27 and November 6, 2025. Their names sound alike, but each governs something different.

| Mechanism | What it concerns | Release and change |
|---|---|---|
| .gitignore during discovery | Finding custom slash commands, subagents and output styles | 2.0.28 (October 27, 2025): discovery stopped respecting .gitignore |
| respectGitIgnore | File searches in the VS Code extension | 2.0.30 (October 30, 2025) and 2.0.31 (October 31, 2025): configuration added, defaulting to true |
| `ignorePatterns` | An entry in project config | 2.0.35 (November 6, 2025): migrated to deny permissions in the localSettings |

**Discovery** is how Claude Code locates a user's own slash commands, subagents and output styles. From 2.0.28 onward, listing one of those files in .gitignore no longer affected whether it was discovered.

**File search in VS Code** has its own switch. The respectGitIgnore configuration controls whether .gitignored files are included in file searches, and its default value is true. It belongs to the VS Code extension and was announced in the notes for both 2.0.30 and 2.0.31. The extension gained another setting soon after: version 2.0.34 (November 5, 2025) made the initial permission mode of new conversations configurable.

**`ignorePatterns`** moved into the permission system. Anyone looking for those patterns on 2.0.35 or later should check the deny permissions in the localSettings instead of the project config.